Scrolling through thousands of log lines, a developer at a camping-gear rental service is hunting for any sign that the storage for gear photos is connected. The company has a Docker Compose stack for trials and a Kubernetes cluster for customers.

No scrolling is needed. A self-hosted Claude Managed Agents server tests its file store, the bucket or directory behind the Files API (in preview), when it starts, and it logs the result in a line that contains `file store`. On Docker Compose, this command prints it:

```bash
docker compose logs cma-server | grep 'file store'
```

On Kubernetes each server runs the test, and the command selects them by label:

```bash
kubectl -n cma-server logs -l anthropic.com/role=server --tail=-1 | grep 'file store'
```

A ready store is reported as `the file store works: the server wrote, read and deleted an object`.